A nonprofit's development coordinator already keeps the annual gala in RSVPify and does much of her other planning in Claude. She wants to know whether the two can work together, and where she would go to set that up.

RSVPify is listed in the Claude marketplace at claude.com/marketplace/plugins/rsvpify. The listing presents it as a connector, an add-on that lets Claude act in RSVPify, and its tagline reads "Run your event operations in RSVPify, end-to-end". The description widens that to running event operations "with RSVPify and Claude, end-to-end."

To begin, she opens that page and selects the "Add to Claude" option, which opens in a new tab. According to the listing, the connector then lets her handle work such as guest management and reports for the gala without leaving the conversation.